Pins and sections set up in Claude's new look, the beta layout for Free, Pro, Max and Ultra plans, can turn up on an iPhone or iPad with their order preserved. The place to look is the side menu of Claude for iOS. A device needs iOS 26 or later plus the latest app version, and even then the rollout is gradual. Connector apps pinned to the sidebar are left out, and an older project unpinned in the app may need unpinning on the web as well.